**Recovery drill: a full outage followed by a restore**

This exercise is for operators of self-hosted Claude Managed Agents who use scheduled deployments, meaning agents that the server starts in a new session at set times. Assume that every server went down at 01:10 and that recovery requires last night's backup.

**Step 1: pause before starting.** A restore rolls back pauses and archives made after the backup was taken. A schedule that an administrator archived since then can come back to life. Pause the restored schedules first, and only then start a server.

**Step 2: know what an outage drops.** Missed runs aren't all replayed. After every server has been down, only the most recent missed run of a schedule starts, and only when it is under an hour late. If service returns at 04:20, a daily 02:00 job is more than two hours late and doesn't start. Search the server's log for this text to see what was lost:

```
skipped a deployment's scheduled runs
```

**Step 3: check the alert path.** To be told when a scheduled run starts no session, send the server's metrics to Prometheus, then load the `CMAScheduledRunsMissed` rule from `monitoring/prometheus-alerts.yaml`, which ships in your release's archive. When it fires, the `deployment_id` in the server's log identifies the affected deployment.

**Step 4: verify real output.** A run is recorded as successful the moment its session starts. A model call that fails afterward doesn't change that status. Open the session history for the first runs after recovery to see whether the agent completed its work.